The bill for a library's book-tagging project came in a little above the cap that its developer had configured for the project's Workspace in the Claude Console. The developer had counted on that cap stopping the bulk job at the exact amount and suspects a bug.

The tagging ran through the Message Batches API, which processes large volumes of Messages requests asynchronously, and a small overage is a known limitation there. Because of high throughput and concurrent processing, batches might go slightly over the spend limit configured in the Claude Console for the Workspace. The limit is therefore not exact to the cent for batch work. When the library has a firm budget figure, the developer can set the Workspace spend limit somewhat below it, which leaves room for a slight overshoot.